Results from Snowflake's `/api/v2/` endpoints always report their format as `"jsonv2"`, whatever the request asked for. A client therefore gains nothing by specifying a result format when it submits a statement. According to the snowflake-api skill in Anthropic's claude-tag-plugins repository, the request field that these endpoints ignore, and that can be left unset, is `resultSetMetaData.format`.